**Console setup that the linked billing code exchange depends on**

An app using linked billing, in the Claude Platform OAuth beta, needs three things configured in the Claude Console before it can exchange a customer's authorization code. It needs an operator service account, the identity that the app sends its own requests as. It needs a non-archived default workspace. That service account must also belong to the workspace, and the built-in **Default** workspace is one possible choice. A gap in any of them makes the exchange fail with `unauthorized_client`. A missing account yields the description `the client is not registered for this grant`, while either workspace fault is named in `error_description`.